The owner of a small furniture shop in Glasgow handles legal matters alone and does not know where to find counsel.

When a user tells the `regulatory-legal` plugin's cold-start interview (anthropics/claude-for-legal) that they lack regular attorney access, the skill has Claude add guidance. It names the professional regulator's referral service as the fastest starting point: the state bar in the US, the SRA/Bar Standards Board in England & Wales, the Law Society in Scotland, Northern Ireland, Ireland, Canada and Australia, or the jurisdiction's equivalent. Many, it says, offer free or low-cost initial consultations.

For the Glasgow owner, that means the Law Society. The skill also says local law school clinics and, in the US, SCORE mentors can point small businesses in the right direction, and that legal aid organizations cover many practice areas for individuals.